Classifying history edits is a step in auditing a Claude API harness for preserved thinking, the check that ties each `thinking` block's signature to the system prompt, tools and messages that came before it. Each edit gets four entries: its cause in the API's words (the `pattern`), its location in the code, the traffic class it affects, and whether it is deliberate or accidental. A compaction the product relies on is deliberate, and so is a user-invoked reset that begins a new conversation. An unneeded system prompt timestamp is accidental.